When a machine lacks Python before M5Stack onboarding, the fix depends on the operating system. Linux uses the distro manager: apt-get with `python3 python3-pip` on Debian/Ubuntu, dnf with the same two packages on Fedora, and pacman with `python python-pip` on Arch. A Mac normally has `/usr/bin/python3` already; otherwise `brew install python@3.13` applies, and Homebrew is installed only with the user's confirmation. Windows uses winget, followed by a new terminal if `python` is not visible, since only new shells pick up PATH changes:

```bash
winget install -e --id Python.Python.3.13 --silent --accept-source-agreements --accept-package-agreements
```

These instructions to Claude come from the m5-onboard skill in Anthropic's cwc-makers plugin.